# Code Review: An Explicit-Schema Tool with a Hand-Written Loop (Anthropic Go SDK)

The pull request adds a weather tool using the Anthropic Go SDK's beta tool helpers. It opens with these lines:

```go
weatherTool, err := toolrunner.NewBetaTool("get_weather", "Get current weather for a city", schema, handler)

func handler(ctx context.Context, input GetWeatherInput) (string, error)
```

**Comment 1: return values.** `toolrunner.NewBetaTool` gives full control by taking an explicit `anthropic.BetaToolInputSchemaParam`, and it returns only the tool. The `err` belongs with `NewBetaToolFromJSONSchema` and `NewBetaToolFromBytes`, so drop it here:

```go
weatherTool := toolrunner.NewBetaTool(
	"get_weather",
	"Get current weather for a city",
	anthropic.BetaToolInputSchemaParam{
		Properties: map[string]any{
			"city": map[string]any{
				"type":        "string",
				"description": "The city name",
			},
		},
	},
	handler,
)
```

**Comment 2: handler signature.** A `toolrunner` handler returns `anthropic.BetaToolResultBlockParamContentUnion` and an error. Wrap the string in a text block under `OfText`:

```go
func handler(ctx context.Context, input GetWeatherInput) (anthropic.BetaToolResultBlockParamContentUnion, error) {
	return anthropic.BetaToolResultBlockParamContentUnion{
		OfText: &anthropic.BetaTextBlockParam{Text: "Sunny in " + input.City},
	}, nil
}
```

**Comment 3: the custom loop.** The pull request description says that the change also dispatches tool calls by hand in order to log them. `BetaToolRunner`, created with `client.Beta.Messages.NewToolRunner`, already does the dispatching. On every iteration it sends the current messages to Claude, and when the `StopReason` is `tool_use` it runs the requested tools in parallel and appends their results to the conversation. For the logging, range over `All()`, which yields each message, and switch on the type of each content block:

```go
for message, err := range runner.All(ctx) {
	if err != nil {
		log.Fatal(err)
	}
	for _, block := range message.Content {
		switch b := block.AsAny().(type) {
		case anthropic.BetaTextBlock:
			fmt.Println("[assistant]:", b.Text)
		case anthropic.BetaToolUseBlock:
			fmt.Printf("[tool call]: %s(%v)\n", b.Name, b.Input)
		}
	}
}
```

`BetaTextBlock` exposes `Text`, while `BetaToolUseBlock` exposes the tool's `Name` and `Input`.